An agency maintains assistants for several furniture retailers, some on Claude Fable 5.2, 5.1 or 5 and others on Claude Opus 5.6, 5.5 or 5. The team wants one backup model name in a shared config to take over declined requests for all six.

On Claude Platform, an entry in a `fallbacks` list, or a retry that redeems fallback credit, must be a permitted fallback model of the model requested. `claude-opus-4-8` is permitted for all six: Claude Fable 5.2, Fable 5.1, Fable 5, Opus 5.6, Opus 5.5 and Opus 5. For Claude Opus 5 it is the only permitted choice.

`claude-opus-5` covers five of them: Claude Fable 5.2, Fable 5.1, Fable 5, Opus 5.6 and Opus 5.5. The single shared value is therefore `claude-opus-4-8`, provided the agency can access it, because an inaccessible model counts as not permitted.